**Glossary: obviousness terms in the ip-legal invention-intake skill**

These terms come from Screen 2 of `/ip-legal:invention-intake`, a first-pass screening skill in Anthropic's claude-for-legal repository. The screen is not a § 103 analysis. Claude is instructed to flag points for further investigation and never to conclude obviousness or non-obviousness.

**POSA.** A person of ordinary skill in the art. The screen asks whether this person would have arrived at the combination based on what is known.

*Red flags (🔴), each prompting further investigation*

**Known elements in a predictable way.** The skill's illustration is putting a known sensor on a known machine to measure a known thing.

**Routine optimization.** An existing parameter is tuned, as in "we tuned the existing parameter from X to Y and got better results."

**Design choice without functional advantage.** An aesthetic, ergonomic or stylistic change that leaves how the thing works unchanged.

**Obvious to try.** The invention is one of a small number of identified solutions, with a reasonable expectation of success.

*Green flags (✓)*

**Teaching away.** Prior art expected the opposite result, or said that this approach wouldn't work.

**Unexpected result.** The combination produces something the POSA would not have predicted.

**Long-felt need.** The problem was already known, and attempts to solve it had failed.